Podcast guests on Nadia's interview site often have a better microphone or webcam plugged in than the one the call is using. She wants a settings menu that lists their hardware and lets them choose.

The partner-built Zoom plugin in Anthropic's knowledge-work-plugins GitHub repository covers device selection in its Custom Video guide for the Zoom Video SDK on the web. Listing and switching happen on different objects. The lists come from `ZoomVideo`, and the switch is made on the media stream:

```javascript
const cameras = await ZoomVideo.getCameras();
const mics = await ZoomVideo.getMicrophones();
const speakers = await ZoomVideo.getSpeakers();

const stream = client.getMediaStream();
await stream.switchCamera(deviceId);
await stream.switchMicrophone(deviceId);
```

Nadia fills her menu from the lists of cameras, microphones and speakers. When a guest picks a camera, she passes its device ID to `stream.switchCamera`, and a chosen microphone's ID goes to `stream.switchMicrophone`.